Three business units at a manufacturing group each host Claude Managed Agents for maintenance-log agents, and each reaches Claude differently. One uses Amazon Bedrock, one uses Microsoft Foundry, and one routes through a gateway. A developer must report which units can get automated reviews of risky sessions.

The feature is risk detection, available in self-hosted Claude Managed Agents. Its supported inference providers are the Claude API, Amazon Bedrock, Claude Models on Google Cloud (Google managed), and Microsoft Foundry. The first two units are on supported providers, though the Foundry unit has to map the model ID if its deployment's name differs from it.

The third unit needs a closer look. With `inference.provider` set to `gateway`, the **Risk detection** page appears, but every check fails immediately. Seeing the page isn't evidence that the feature works, so the developer checks the provider setting on each server.